`drop_block`, an opt-in behavior of the Claude API's preserved-thinking check, changes how a mismatch shows up and leaves its cause in place. A mismatch arises when the harness (the code that builds requests) edits content that came before a `thinking` block. With `drop_block`, the 400 error goes away and the affected reasoning is lost silently, so the harness is still broken. The migration guide for Claude Fable 5.2 calls the option a stopgap.